**Is there a plugin in the Claude marketplace that lets Claude reach SmartBear tools? Our team uses Zephyr and BugSnag, and I think I saw something like that listed.**

Yes, the plugin is called SmartBear MCP, and it is listed in the Claude marketplace. Its listing describes it as an "MCP server for AI access to SmartBear tools, including BugSnag, PactFlow, QMetry, Reflect, Swagger, Zephyr and QTM4J." Both of your tools, Zephyr and BugSnag, are among the seven named. The other five are PactFlow, QMetry, Reflect, Swagger and QTM4J. You can find SmartBear MCP at https://claude.com/marketplace/plugins/smartbear-mcp, where the listing has an "Add to Claude" link.